**What kinds of actor can the Claude cost endpoint return?**

*I'm writing a parser for `group.actor`. What variants do I handle, and can I just get totals per kind of identity?*

Handle four variants, switching on `type`. The Claude API's beta `GET /v1/organizations/analytics/cost` endpoint returns `user_actor` (with a tagged `user_id`), `service_account_actor` (with `service_account_id`), `federated_actor` (with `provider` and `subject`) or `api_actor` (with `api_key_id`).

For totals per kind, group by `actor_type`:

```http
GET /v1/organizations/analytics/cost?starting_at=2026-09-01T00:00:00Z&group_by[]=actor_type
anthropic-beta: analytics-usage-cost-2026-08-24
```

The `group.actor_type` field takes the same four values and matches `actor.type` when `actor` is set. It is populated only when `actor_type` itself is in `group_by[]`.